For an observability platform to display your application's work and the Claude API's work as one trace, it must receive your span, the SDK span inside it, and the API span inside that. Getting this nesting in Python means calling the Anthropic SDK while your span is current, as in this Managed Agents call:

```python
from opentelemetry import trace

tracer = trace.get_tracer("my-service")
with tracer.start_as_current_span("summarize_issues"):
    client.beta.sessions.events.send(
        session.id,
        events=[{
            "type": "user.message",
            "content": [{"type": "text", "text": "Summarize the open issues"}],
        }],
    )
```

The prerequisite to set up in your application is SDK tracing.